Bash, file read/write and Task are all available to the agent that participants build in Anthropic's StockPilot workshop, through `agent_toolset`. The agent uses these tools without any access to the participant's own machine. Each session gets an isolated container, and the uploaded inventory CSVs are placed in it at `./data/`. That per-session container is the Claude Managed Agents sandbox.